Analyzing a company's whole document repository might mean processing millions of files. Anthropic used this case to show the kind of large-scale data work that used to be impractical or too expensive and that becomes more affordable when queries to Claude are discounted for batching. The discount in question belongs to the Message Batches API, which Anthropic announced on October 8, 2024.